"Context is leverage" is a principle from Claude Academy's AI Capabilities and Limitations course. It means that the same task given to an AI model can go from a mediocre first draft to something genuinely useful when the right context is supplied upfront. The context in question is the kind only the user holds: a style guide, a past example of good work, or constraints specific to the user's role or audience.